A newly hired junior engineer had the Griffin31 plugin added to Claude and a customer's tenant to work on that morning. She wasn't sure whether she needed to memorize some special command to begin, and she asked a colleague how a session is supposed to open.

A greeting is enough, according to the description of the plugin's `get-started` skill. It tells Claude to "Start here whenever the engineer greets Griffin or Griffin31 (hi, hello, hey Griffin) or starts work on a tenant, before replying." Two things trigger it: a greeting such as "hi", "hello" or "hey Griffin", or the start of work on a tenant. The skill comes first, ahead of any reply. Its job is to open the Griffin31 account and get to fixing fast. She could therefore type "hey Griffin", or simply begin on the tenant, and either one matches what the skill describes.